A link-checking service for marketing sites runs its browser on a cloud instance. During testing, an approved page redirects to `169.254.169.254`, and the browser follows despite the allowlist.

The browser toolset in the Anthropic Python and TypeScript SDKs (beta) runs a URL policy only on the URL in a `navigate` call. A redirect, or a link Claude clicks, can still lead to three kinds of internal destination:

- Loopback: `localhost` and `127.0.0.1`.
- Link-local addresses, including the cloud metadata address `169.254.169.254`.
- Private network ranges.

Egress rules on the container, meaning network rules for outbound traffic, can block the link-local and private addresses, which handles the redirect this team saw. Loopback is a separate problem, because rules enforced outside the container can't block it. The team should also intercept requests in its driver with the policy's rules, checking redirect hops with a hook that sees them.